A hotel-linen supplier's help desk lumps every refusal from its Claude network-list tool under "access problem", and tickets reach the wrong people. Four responses from the Admin API's IP allowlist endpoints (beta, header `anthropic-beta: admin-ip-allowlist-2026-10-22`) need separate handling.

- **401:** the credential is missing, invalid or scoped to a workspace, or it was created for a parent organization and not in one of its organizations. Use a credential for this organization.
- **Plain 403:** the Enterprise Admin API key lacks the scope, or the linked account's role can't manage the allowlist. Use a credential with that access.
- **400 `organization_type_not_supported`:** the organization's type isn't served, for example one no longer on Claude Enterprise. Use a credential from a Claude Console or Claude Enterprise organization.
- **403 `ip_allowlist_changes_disabled`:** Anthropic sets this list, so it can be read but not replaced. Contact Anthropic support.